To archive a workload identity federation rule in the Claude API, a caller puts the rule's ID in place of `{federation_rule_id}` and sends `POST` to `/v1/organizations/federation_rules/{federation_rule_id}/archive`. The call has to be authenticated with an `org:admin`-scoped OAuth access token, since it does not take an Admin API key. This beta endpoint, one of the organization federation rule operations, is named Archive Federation Rule.